An architecture firm tracks the cleanup of old Claude projects on a status board. When a repeated delete call returns a 403, the board flips the project to "still present", and a developer is about to reopen the ticket.

That status is not justified. For a project in the new projects experience, two 403 responses from Claude's Compliance API can also come after an earlier call already deleted the project:

- the 403 with `organization_compliance_restricted` in `error.details.error_code`
- the 403 with no error code, whose message can begin `Your API key can delete this kind of`

Neither one proves that the project still exists. After either response to `DELETE /v1/compliance/apps/projects/{project_id}`, the board should record the state as unknown until the project's removal has been checked separately.